"Where is the switch that lets Anthropic's people look at flagged conversations?" asks a developer whose car-repair manual assistant has just moved to Enterprise Frontier Safeguards (EFS), a beta offering on Claude Platform. He would rather not staff that work himself and assumes it can be handed over.

The feature he describes is Anthropic Human Review, also called Human Review. When it is on, a small, specialized team at Anthropic can review what automated safety monitoring finds, that is, the output of automated systems that look for patterns of misuse across many requests. With EFS, Anthropic Human Review is always off, so it can't be enabled for this workspace. EFS includes review of findings by people at the customer's organization, and the repair-manual team has to assign someone to it. Anthropic Human Review can be on for workspaces on Anthropic-managed storage, which aren't on EFS.